To observe verdicts on Claude's tool calls without stopping any of them, a Claude Enterprise organization using Inference hooks keeps **Validate tool calls** on, so tool call frames go to its AI security server while nothing is blocked. Uploads are not quite as free: if the beta **Check files** switch is on, a small number of files are still turned away, for instance when Anthropic is unable to read the organization's settings. Both behaviors belong to shadow mode, where the server's deny verdicts are returned but not enforced.